# Input and Output Compared in a Zoom Scribe Batch Request

Anthropic's GitHub repository anthropics/knowledge-work-plugins hosts a partner-built Zoom plugin for Claude. The plugin's scribe skill includes the file `skills/scribe/examples/batch-webhook-pipeline.md`, titled "Batch Job + Webhook Pipeline", which recommends Zoom Scribe batch mode for asynchronous processing of stored archives. Its sample request describes the audio to read in an `input` object and the place for transcripts in an `output` object. The two look alike but use different field names.

| Aspect | `input` | `output` |
|---|---|---|
| Storage field | `"source": "S3"` | `"destination": "S3"` |
| Field set to `PREFIX` | `"mode": "PREFIX"` | `"layout": "PREFIX"` |
| Location | `"uri": "s3://example-bucket/audio/"` | `"uri": "s3://example-bucket/transcripts/"` |
| Credentials | its own `auth.aws` block | its own `auth.aws` block |

Both URIs are S3 prefixes in a placeholder bucket, one for audio and one for transcripts.

Credentials are not written once and shared in the example. Each object carries a separate block of the same shape, with three AWS fields:

```json
"auth": {
  "aws": {
    "access_key_id": "...",
    "secret_access_key": "...",
    "session_token": "..."
  }
}
```

Neither object holds the language or the other processing options. Those sit in a sibling object called `config`, where the example sets three values: `"language": "en-US"`, `"word_time_offsets": true` and `"channel_separation": true`.